Eclipse Jetty's `jetty-util` module was the pilot in a Java 8 to 17 trial of Anthropic's code-modernization plugin for Claude Code. The same 946 tests gave the same results on both versions. Fifty tests were added for the 25 of 56 critical rules that had none, making 996 tests on each version with no differences. Building and running both versions found six changes that reading the code had not predicted, including a direct buffer reported as memory-mapped on 17, a bundle plugin writing an invalid manifest while reporting SUCCESS, and a JDK 13 to 16 build that would have shipped Java 8-labelled classes that crash on Java 8.